**`match.audience`, `match.claims.oid` and `match.claims.tid`**

These three fields define what an Anthropic federation rule checks in the Microsoft Entra token of an Azure Kubernetes Service (AKS) pod on Entra Workload Identity. `match.audience` holds, for v2.0 tokens, the client ID GUID of the app registration representing the Claude API audience; copy it exactly from the decoded `aud`. `match.claims.oid` holds the managed identity's object ID, and `match.claims.tid` holds the tenant ID.

```json
"match": {
  "audience": "<APP_ID>",
  "claims": {
    "oid": "9f8e7d6c-1a2b-3c4d-5e6f-...",
    "tid": "<TENANT_ID>"
  }
}
```